**Q: Am I right that sending a new contact invitation in Zoom Team Chat has a scope without the admin suffix? I'd like to confirm before I set up OAuth.**

Yes. In the granular OAuth scopes reference that ships with the Zoom plugin in Anthropic's knowledge-work-plugins repository, the Team Chat endpoint "Send new contact invitation" is listed with two scopes, one unsuffixed and one ending in `:admin`:

```
team_chat:write:contact_information
team_chat:write:contact_information:admin
```

The word "invitation" does not appear in either scope name. The resource segment is `contact_information`, under the `team_chat:` prefix with the `write` action. This endpoint is the only entry in the reference's Team Chat Invitations table.